**`adaptive`: a mode of thinking**

The word `adaptive` identifies a thinking mode in the Claude API, the one in which Claude determines when and how much to think. It has no place in `output_config.effort`, which takes a level such as `low`, `medium` or `high`. This Python request to Claude Sonnet 5.5, where adaptive thinking is already the default, passes a real level:

```python
import anthropic

client = anthropic.Anthropic()

response = client.messages.create(
    model="claude-sonnet-5-5",
    max_tokens=4096,
    messages=[{"role": "user", "content": "Compare two caching strategies for a web app"}],
    output_config={"effort": "high"},
)
```